**How to get set up with Unpaid Intern and recover when stuck**

Unpaid Intern is a work plugin on the Claude marketplace. These steps rest on what its listing says about setup, connections and commands.

1. **Find out how much access you have.** The listing states that the plugin works with as much or as little as your company allows. The range it gives runs from fully connected at one end to chat only at the other.

2. **Follow the guided setup.** According to the listing, setup is guided.

3. **Resume an interrupted setup with `/connect`.** One of this command's three jobs is to pick up where setup left off.

4. **Add tools later with the same command.** When you want another work tool attached, `/connect` is also the command that connects it.

5. **Repair a failed connection.** The third job of `/connect` is to fix a tool that won't connect.

6. **Ask for a second explanation with `/bro`.** If an answer loses you, this command goes back over it. The listing describes it as "Re-explain the last answer like I got lost," so it applies to the most recent answer.

7. **Learn the full command set.** The listing shows six commands: `/briefing`, `/bro`, `/capture`, `/close`, `/connect` and `/debrief`. Two of them, `/connect` and `/bro`, are the ones used in the steps above.